**Checking a batch through Google Cloud**

Lucía catalogs museum objects and runs bulk description jobs with Claude through her institution's Google Cloud project. She already uses the `gcloud` command-line tool and wants to see whether yesterday's job has finished.

On Google Cloud (Anthropic managed), she uses the Retrieve a Message Batch call at `claude.googleapis.com`, with a gcloud access token as the Bearer token:

```bash
curl https://claude.googleapis.com/v1/projects/$ANTHROPIC_GOOGLE_CLOUD_PROJECT/locations/global/workspaces/$ANTHROPIC_GOOGLE_CLOUD_WORKSPACE_ID/invoke/v1/messages/batches/$MESSAGE_BATCH_ID \
    -H 'anthropic-version: 2026-10-21' \
    -H "Authorization: Bearer $(gcloud auth application-default print-access-token)"
```

The URL carries her project, the `global` location and her workspace ID, followed by `/invoke` and the usual path `/v1/messages/batches/` with the batch's ID. The command `gcloud auth application-default print-access-token` supplies the token inline. Lucía sets the three variables and runs it.